Work interrupted by a spend cap in Claude Managed Agents (beta) does not have to start over. Give the session a cap higher than the list cost it has consumed so far, and the agent picks up the unfinished turn exactly where it halted, keeping its context. In Anthropic's cookbook example, a research agent stopped at $0.12, the cap went up to $5.00, and the agent went on to finish its brief. The value to raise is `max_list_cost`, changed through `sessions.update`, and the pause it clears is the one marked `budget_reached`.